A general counsel at a logistics firm has been told the company will soon hire staff in Germany. She wants to begin planning but cannot remember what to type, or whether she must name the country up front.

In the employment-legal plugin of Anthropic's claude-for-legal repository, the skill that starts planning for a new country is `expansion-kickoff`. Its argument hint is `[country name]`, so the usual form puts the country after the command:

```
/employment-legal:expansion-kickoff Germany
```

Naming the country is optional at that point. She can also run the command with nothing after it:

```
/employment-legal:expansion-kickoff
```

With no argument, the skill asks which country she means. Either form begins the same international expansion project, which ends with a persistent tracker for that country.